**Fast mode is one answer among several**

Fast mode, the paid Claude API option set with the `speed` field, shortens the wait for Claude's output, but two other changes act on that same part of the wait and add no cost. One is a specified output shape, meaning a stated form for the answer. The other is a lower effort level, where effort governs how many tokens the model spends. Both work by reducing the number of output tokens. Being free does not exempt them from testing: each needs the eval as much as fast mode does.